Key names like "quiz-prod-2" and "hints-test-old" were the only thing telling one project from another at a small studio making trivia and puzzle apps. With a dozen Claude API keys in one list, nobody could say how much the trivia app used compared with the puzzle app.

Workspaces, added to the Developer Console on September 10, 2024, were built for this kind of sorting. They allowed developers to group API keys and to track usage by project. The studio could set up one Workspace for the trivia app and another for the puzzle app, group each app's keys there, and follow usage per project without decoding key names.

The same release also let Workspaces carry custom spend or rate limits and control access with user roles.